A status line that reads out the model's current activity needs brief labels, not paragraphs of summarized reasoning. Claude Opus 5.6 can stream such labels, and a developer should expect to give up the thinking summary in exchange, because the labels stand in for it. On Claude 4 and later models this option is a beta feature. Its name is thinking titles, and a request selects it by setting `display` to `"titles"`:

```text
display: "titles"
```